# Questions and answers: logs, labels, and tenant boundaries in Claude's Microsoft 365 connector

These answers cover work or school accounts tied to a Microsoft Entra tenant.

**Where can an administrator see what the connector accessed?**
In the organization's Microsoft 365 audit log, available through the M365 Compliance Center. All Graph API calls from the connector are logged there with timestamp, user, operation performed, and resource accessed.

**How long are those entries kept?**
Retention periods match the organization's Microsoft 365 audit policy.

**Does Anthropic log anything in addition?**
Yes, authentication events and tool execution events.

**What is recorded about sensitivity labels?**
For Enterprise organizations, the organization's audit logs record connecting or disconnecting a Microsoft Entra tenant and changes to blocked labels. When label blocking refuses content, that refusal isn't recorded as a separate event in Claude's audit logs.

**What does connecting a tenant for labels give access to?**
A Microsoft Entra administrator completes a separate sign-in that uses `openid`, `profile`, `User.Read`, and `SensitivityLabel.Read`. Its purpose is to check the administrator's role and read the tenant's label list; files and email aren't read. The connector's own label checks require nothing beyond its existing permissions list.

**The server accepts tokens from many tenants. What keeps them apart?**
It uses the common tenant configuration to accept tokens from any Microsoft Entra ID tenant, and it validates the tenant ID (the `tid` claim) in each user's token. Graph API tokens obtained through On-Behalf-Of (OBO) exchange are scoped automatically to the user and their tenant. Microsoft Graph's OAuth 2.0 implementation is designed so that cross-tenant token access is cryptographically prevented.